Consider a team whose Claude workspace handled requests for months before the team set up Anthropic's beta Zero Data Retention offering on it. The data written during those months is not moved. It sits where it was originally written until it expires. Only traffic sent once the setup has taken effect comes under Enterprise Frontier Safeguards (EFS), which has no retroactive effect.